Hana administers databases for an online retailer. She has been told to write down, as a rule the backup system will follow, which resources get copied, how often, where the copies go, and how long they are kept. She has never set this up in Eon.

The `backup-policy-creation` skill in the Eon plugin for Claude guides users through creating a backup policy in Eon. The marketplace listing names four parts of the process:

1. Choosing the policy type.
2. Defining the resource selector.
3. Configuring schedules with vaults and retention.
4. Submitting the create request.

Hana's questions map onto these steps. The resource selector addresses which resources are covered, and the schedules with their vaults and retention address how often, where, and how long. Submitting the create request is the step that asks Eon to make the policy.